**Q: A row in Claude Code agent view cuts off the question my session is asking. How can I read the whole thing without entering the conversation?**

Use the peek panel, which lets you check on a session and reply from agent view (`claude agents`, in research preview). In Claude Code v2.1.205, the panel began opening with the full status sentence and, for a session waiting on you, its exact question above the reply input.

v2.1.207 refined it. The panel began opening with the sentence that the row truncates, such as that exact question. It also began showing how long a blocked session has been waiting as a single line such as `waiting 3m`, instead of prefixing the same timestamp to both the status sentence and the question.